**How should I read a string like `mcp-tunnels-2026-06-22`?**
*It turned up in a pull request I'm reviewing, next to `managed-agents-2026-04-01`. Are those trailing numbers build IDs?*

They're dates. Both strings are Claude API beta names, the values sent in the `anthropic-beta` header to use experimental features. Such names typically take the form `feature-name-YYYY-MM-DD`: the feature comes first, and the date marks when the beta was released. So `mcp-tunnels-2026-06-22` splits into `mcp-tunnels` and June 22, 2026, and `managed-agents-2026-04-01` splits into `managed-agents` and April 1, 2026. The pattern is usual rather than guaranteed, so during review check each value against the exact name in the feature's documentation.